What a company sells and to whom, its positioning or value proposition, and the differentiators it wants highlighted are recommended details to supply before a competitor analysis in Anthropic's Marketing plugin, but the user may leave them out. Competitor names cannot be left out: one or more must be given. These are the input rules of the plugin's competitive-brief skill.